**Q: I'm retrying with a fallback credit token and added `resumption` to the retry to make it resumable. Now I get `resumption_token_required`. Doesn't the fallback credit token count as the token?**

It doesn't. A fallback credit token and a resumption token are separate things. In Resumable Messages (beta, Claude Platform), a request that has a fallback credit token and no resumption token gets the 400 error `resumption_token_required`.

A fallback credit token comes from a request that was made without Resumable Messages, and its retry should match. Take `resumption` out of the retry and send it with the fallback credit token.